**A teammate insists we need two separate Managed Agents, one for the agent toolset and one for GitHub MCP tools, since a second tool call on the Java builder would replace the first. True?**

Your teammate is mistaken. In the Anthropic Java SDK, `AgentCreateParams.builder()` accepts `.addTool(...)` repeatedly, so a single agent can hold the agent toolset and an MCP toolset together. Here `agentToolset` is an already built `BetaManagedAgentsAgentToolset20260401Params`:

```java
var agent = client.beta().agents().create(AgentCreateParams.builder()
    .name("GitHub Assistant")
    .model(BetaManagedAgentsModel.of("claude-opus-5-6"))
    .addMcpServer(BetaManagedAgentsUrlMcpServerParams.builder()
        .name("github")
        .url("https://api.githubcopilot.com/mcp/")
        .build())
    .addTool(agentToolset)
    .addTool(BetaManagedAgentsMcpToolsetParams.builder()
        .mcpServerName("github")
        .build())
    .build());
```

This beta call produces one claude-opus-5-6 agent with both toolsets. Credentials for the GitHub server go in a vault attached to the session.